The Identity Provider (IdP) link of a Claude parent organization is normally limited to one IdP. A parent organization stores single sign-on (SSO) settings for the Claude or Claude Console organizations linked to it, and under this limit every one of those organizations must be managed through the same IdP. One exception exists: the limit doesn't apply to a parent that is enrolled in Centralized Management and also has a Claude Enterprise organization or an eligible Claude Platform organization.